The Core Maintainers of the Model Context Protocol (MCP) project decide on a Specification Enhancement Proposal (SEP) that has the `in-review` status. They can accept it, reject it, or return it with feedback, which sends it back to `draft`. The sponsor, the person acting for the sponsoring group, records an `accepted` or `rejected` outcome in two places: on the pull request and in the SEP header.